A developer writing a release-notes generator builds the login request to Anthropic by hand in a shell script. The call returns status 400. She opens the Claude Console's log of exchange attempts and finds nothing there.

Her script calls `POST /v1/oauth/token`, the Workload Identity Federation endpoint that exchanges an identity provider's JWT for an Anthropic token. It answers `400 invalid_request_error` in three cases:

- `federation_rule_id` is malformed. It should be an `fdrl_` ID.
- A required request field is missing.
- `workspace_id` is present but is neither a well-formed `wrkspc_...` ID nor the literal `default`.

The empty log is expected. These requests are rejected before the rule's organization is confirmed, so the authentication history gets no entry. The place to look is the response message, which names the problem directly. For a bad `workspace_id`, the message states the expected format.